A tutoring app keeps each student in one chat for a whole term. The history is summarized automatically, and the developer wants that summary to be reusable across follow-up questions instead of treated as fresh input each time.

Threshold compaction on the Claude Messages API (beta, header `compact-2026-01-12`) produces such summaries. Once input tokens reach a set trigger, the API returns a `compaction` block that stands in for the older context. This block works with prompt caching: the app can place a `cache_control` breakpoint directly on it when sending it back inside an assistant message, and the summarized content gets cached.

```json
{
  "role": "assistant",
  "content": [
    {
      "type": "compaction",
      "content": "[summary text]",
      "cache_control": { "type": "ephemeral" }
    },
    {
      "type": "text",
      "text": "Based on our conversation..."
    }
  ]
}
```

The breakpoint sits beside `type` and `content` on the block itself.